**Q: Can I gate a CI pipeline on `claude plugin test`? Exit codes?**

Yes. The command, which runs the tests for a Claude Code mod, exits with status 1 when a test fails, so it works in CI. Its output names every test and says whether it passed, with timings that vary between runs:

```text
(pass) /tally reports the tool calls the mod has seen [22.87ms]
```

A failing test isn't the only cause of status 1. If your own mods can't load in the shell that runs the command, it prints a line starting `claude plugin test: hooks modules are turned off`, gives the reason, and also exits with status 1. When a CI job goes red, look for that line in the log to tell the two cases apart.